**"Stronger model at lower effort": mechanism and limits**

"Stronger model at lower effort" names a cost pattern on the Claude API: a more capable model tends to spend fewer tokens on the same task, so at reduced effort it can beat a weaker model on both cost and score. Measurements support the direction of the token saving, not a fixed magnitude. The pattern was seen at list prices and on ordinary-sized tasks, and it varies by benchmark. A staircase walk over model and effort therefore checks it against the app's own eval and does not assume it.